A conference-planning app has an agent on Claude Managed Agents that drafts speaker introductions. Organizers know the exact biography page for each speaker, and the developer wants the agent to read that page and not hunt for it.

The address belongs in the text of a `user.message` event, for example "Draft an intro from https://example.com/speakers/lee". Starting October 7, 2026, the `web_fetch` tool in Claude Managed Agents, which retrieves web pages for the agent, fetched only URLs that had already appeared in the session. A URL in a user message's text counts. So does one that came back in a `web_search` result, or one found inside a page that `web_fetch` returned earlier, so links on the biography page can be followed afterward. The restriction reduces the risk of data exfiltration.